**Our company card was replaced and the old one is still on our Claude Console account. I've looked around and can't find where to change it. Any pointers?**

First check your role, because you need to log in to the Claude Console with an Admin or Billing role to do this. Then go to the Billing page at platform.claude.com/spending/billing and look next to your current payment method for a pencil icon. Clicking it opens the "Update payment method" modal. Enter the new card details there and click "Update." If you don't hold either role, ask a colleague with an Admin or Billing role to make the change.